**`resumption` on the request that carries tool results**

`resumption` stays enabled on the Claude API request that returns client tool results in a Resumable Messages (beta) conversation, but the token is left out:

```json
"resumption": {"type": "enabled"}
```

The results themselves go in a new `user` message, which holds one `tool_result` for each call that the application ran. This request follows a response whose `stop_reason` was `tool_use`, and it uses the `resumption-2026-10-08` beta header.